**Telling who opened a pull request from who contributed to it**

To test only the account that opened a pull request, a condition in `.claude/approvals.yml` uses `pr/opened_by`. To test that account together with everyone who wrote or pushed a commit, the group Claude Approvals calls known authors, it uses `pr/authors`. The rule fragment below asks for fewer approvers on Dependabot's pull requests. The reduction ends when a different account pushes to such a pull request, because the override then no longer lowers the rule's requirement.

```yaml
    verdict: { claude: comments, seats: 2 }
    override:
      - { if: "pr/opened_by = bot:dependabot", verdict: { claude: comments, seats: 1 } }
```